**Docker setup on Linux (nextflow-development skill)**

For Linux machines, the installation guide of the nextflow-development skill in Anthropic's bio-research plugin sets up Docker for Nextflow with three lines. They install the `docker.io` package, enable and start the Docker service, and add the current user to the `docker` group. The user must then log out and back in.

```bash
sudo apt-get update && sudo apt-get install docker.io
sudo systemctl enable --now docker
sudo usermod -aG docker $USER
# Log out and back in
```